**Eleven required methods for a shopping agent backend**

Eleven is the number of required methods on the backend that a business implements to deploy the shopping agent in Anthropic's anthropics/commerce-agents repository. Beyond those 11, the backend lists `get_account_context`, `get_disclosure` and `checkout_handoff`. The shopping agent is the Claude-based agent that a business embeds in its app for customers. The definition carrying these methods is `StorefrontBackend`, found in the `backend.py` module of the `shopping_agent` package.